**Usage report from the Claude Admin API seems cut short. How do I get the rest?**

The Admin Messages Usage API (`usage_report/messages`) returns data in pages. Check two response fields, `has_more` and `next_page`. While `has_more` is true, repeat the request with the same parameters plus `page` set to the `next_page` value. Stop when `has_more` is false or `next_page` is empty. In this Python loop, `params` is your original query and `headers` carries your Admin API key:

```python
import requests

url = "https://api.anthropic.com/v1/organizations/usage_report/messages"
all_data = []
next_page = None
for _ in range(10):  # page cap
    current_params = params.copy()
    if next_page:
        current_params["page"] = next_page
    response = requests.get(url, headers=headers, params=current_params, timeout=30).json()
    all_data.extend(response.get("data", []))
    if not response.get("has_more", False):
        break
    next_page = response.get("next_page")
    if not next_page:
        break
```

The first request sends no `page` parameter at all.